A systems engineer at a university built an internal dashboard where colleagues manage the tools they use. He wants that dashboard both to show how Claude is set up in Slack and to alter that setup. He also needs to know whether he can reach whole workspaces or only single channels.

The Claude Tag API covers both directions and both levels. Its endpoints let a Claude Enterprise organization read Claude Tag settings and change them, on Slack channels and on Slack workspaces, from the organization's own systems. His dashboard is one such system.

The endpoints are in beta, as Anthropic announced on October 23, 2026. They sit under `/v1/organizations/claude_tag/` and are used with the `experimental-claude-tag-2026-10-21` header. Access comes from an Admin API key that the Primary Owner creates in claude.ai with the `read:claude_tag` or `write:claude_tag` scope.